Amazon S3 data events are the reads, writes, and deletes of objects in a bucket. AWS CloudTrail **Event history** leaves them out, so for a bucket used as customer-owned storage with Enterprise Frontier Safeguards (beta) it shows Anthropic assuming your IAM roles but not the object operations. CloudTrail records these events once you turn on data event logging for the bucket. AWS charges for that logging.